**Questions and answers: the Clutch.co listing for Claude**

*What does Clutch say it does for Claude users?*
Its listing in the Claude marketplace says that Clutch helps people find, compare, and hire agencies and consultants. Marketing, development, design and IT services are the fields mentioned by name, with other fields covered as well.

*How many companies and reviews are involved?*
By Clutch's own account, users get access to data on 430,000+ vetted companies. Those companies are spread across 150+ countries, and the data also takes in 300K+ verified client reviews.

*What does a provider profile contain?*
A profile is Clutch's record for one service provider. The listing says that every profile holds five kinds of detail: client reviews, verified ratings, pricing, the services offered, and location. Because the claim covers every profile, a user weighing two agencies should, on Clutch's description, find the same kinds of information for both.

*Which tools does the listing name?*
There are five:

- `get_service_provider_reviews`
- `recommend_service_providers`
- `send_message_to_provider`
- `get_provider_info`
- `instant_vendor_quotes`

*Does the listing document how those tools are called?*
It does not. The Clutch.co listing shows the tool names only, without inputs, outputs or descriptions of their behavior.

*Whose claims are these?*
The counts of companies, countries and reviews, along with the description of profile contents, come from Clutch's listing in the Claude marketplace.